**Checking my understanding: `latest_version_id` on `anthropic_skill` never comes back empty, so I can skip the null handling?**

Correct. In the Anthropic Terraform provider (`anthropics/anthropic`), the `anthropic_skill` data source always sets `latest_version_id`, because a Skill holds at least one version. The attribute is a read-only String with the ID of the newest Skill Version. That is the same version that `latest` references resolve to, so reading it tells you which concrete version `latest` currently points at.

```hcl
data "anthropic_skill" "example" {
  skill_id = var.skill_id
}

output "newest_version" {
  value = data.anthropic_skill.example.latest_version_id
}
```